Turning on a feature that is still in beta on the Claude API takes two things in Ruby code: the feature's name in an array, and a method that accepts the array. The regular `client.messages.create` call is not such a method. In the Anthropic Ruby SDK, the array is the `betas:` argument, and it is valid only on methods under `client.beta`.

```ruby
# Not valid: betas: on the non-beta path
# client.messages.create(..., betas: ["task-budgets-2026-03-13"])

# Valid: betas: on a client.beta method
# client.beta.messages.create(..., betas: ["task-budgets-2026-03-13"])
```